**Q: The response from updating a Claude API federation rule has an `attributes` map next to the name and scope. Can I fill it in to pull values out of claims?**

Not yet. The beta Update Federation Rule endpoint (`POST /v1/organizations/federation_rules/{federation_rule_id}`) returns `attributes` as a map of names to strings, meant for CEL expressions that extract named values from claims. It is not yet supported, and any non-empty value sent in an update is rejected with 400.

The same object also reports these settings:

- `name` is the rule's slug, for example `prod-deploy-pipeline`.
- `description` is the rule's description text.
- `oauth_scope` holds the space-separated OAuth scopes granted on minted tokens.
- `token_lifetime_seconds` is a number, and an update accepts values from 60 to 86400.